HubSpot's built-in association type IDs, the directional numbers that identify a kind of link between CRM records, include these for contacts, companies and deals. Contact → company is 279, with 1 for the primary variant, and company → contact is 280, with 2 for primary. Deal → contact is 3 and contact → deal is 4. Deal → company is 341 (primary 5) and company → deal is 342 (primary 6). The HubSpot plugin's API reference in `anthropics/claude-tag-plugins` says to discover IDs live when in doubt:

```
GET /crm/v4/associations/{from}/{to}/labels
```